# The shape of a Claude for M365 trace

An OpenTelemetry span records one unit of work, and parent-child links arrange spans into a trace. When Claude for Excel, PowerPoint, Word, or Outlook reports to a custom collector (available to Claude Enterprise organizations and direct-provider deployments), one user turn yields up to six span types.

The root is `agent.query`. Directly beneath it sit `agent.stream` and `agent.compaction`. A tool call appears as `agent.tool_execution`, whose parent is `agent.stream`, or `agent.query` if the tool starts after its model call has ended.

A tool can itself make a model call, recorded as `agent.subagent_stream`. That span is usually a child of the `agent.tool_execution` span of the tool that made the request. PowerPoint slide workers illustrate the nesting. For a slide worker, the parent is the `delegate_slides` span, and the worker's own tool calls are also children of the `agent.tool_execution` span of its `delegate_slides` call.

The sixth type, `file.upload`, stands outside the tree. Each attached file produces one, on either sign-in path, whenever the collector receives spans. It is a separate root with its own trace ID, so it is matched to a turn by `session.id` and timestamp. It carries `session.id`, plus `user.email` under a Claude account or Claude for Government sign-in.

Four of the types can be filtered independently: `agent.query`, `agent.stream`, `agent.tool_execution`, and `agent.compaction` each carry `agent.surface`, `agent.vendor`, and `session.id`. Under a Claude account or Claude for Government sign-in, those four also carry `user.email`, `user.bucket`, `user.account_uuid`, and `organization.id`. The exception is `agent.subagent_stream`, which has none of these attributes.